The file docs/cloud-providers.md in the anthropics/claude-code-action repository holds the setup instructions for running Claude Code Action with AWS Bedrock, Google Vertex AI or Microsoft Foundry. Users of those providers are sent there because the quickstart, which consists of opening `claude` in the terminal and running `/install-github-app`, is only available to direct Anthropic API users.